A new vouch pipeline project starts with up to four files. The stages are described in `pipeline.md`, the wallet is kept in `budget.json`, the witness template is `checklist.md`, and there is also an initial state file. The wallet and the witness template are optional. In the Vouch plugin from the Claude marketplace, the interview-style scaffolding step that creates these files is `vouch-init`.